**A session hangs after the machine wakes**

If your computer slept while a Claude Code background session was partway through a response, that session may not respond once you are back. The fix is to open it. Its process gets restarted, and the unfinished response resumes where it left off. The restart is done by the supervisor, the separate process that hosts the background sessions listed in agent view, the research-preview screen opened with `claude agents`.